# Worked example: four files that Claude Code would not send

Noor is building a product page with Claude Code and has a folder of assets from a design team. Most of the large photos attach without trouble, since Claude Code normally scales big images down on its own before calling the API. Four files fail.

**The poster.** The error begins `Unable to resize image`, the prefix Claude Code uses when it cannot decode an image or shrink it to within the API limits. It continues that the file is a CMYK JPEG over the `2576x2576px` limit. A colleague saw `2000x2000px` in a similar message, which is expected, as the named limit can differ. Claude Code has no way to decode CMYK JPEGs, so Noor re-saves the poster as an RGB PNG. An RGB JPEG would also have worked.

**The banner.** This one is an animated WebP, also over the pixel limit, and Claude Code reports that it cannot decode the first frame. Noor saves that first frame as a JPEG and attaches the still image.

**The render.** The message reads:

```text
Unable to resize image — the file is incomplete, damaged or 0 pixels wide or high. If it is still being written, read it again later. If not, get a new copy.
```

The export is still running, so she waits and tries again. Had it already finished, she would have asked for a fresh copy. A related message, saying that the pixels could not be decoded and the file is over the API limit, would have called for re-saving as PNG or JPEG.

**The brand manual.** At 140 pages, the PDF passes the cap of 100 pages or 20MB and fails with `PDF too large`. Noor asks Claude to read a page range with the Read tool instead. Extracting the text with `pdftotext` and giving Claude the output file's path was her other option.